For an auction house's cataloging assistant, an engineer plans to save each Claude reply locally only when the response shows that the server failed to keep it. He searches the response for such a flag and finds nothing.

No such signal exists. With message threads, a beta Messages API feature that uses the header `message-threads-2026-08-12`, no response says whether the API stored that turn, and some turns aren't stored. Examples are a turn written by a fallback model and one that ended in a tool call cut off by `max_tokens`. The gap shows up on the next continue request, as a 404 with the error code `thread_not_found`.

The application therefore stays the source of truth. It should save every message, Claude's replies among them, and ship with a replay path from day one: a new `"thread": {"type": "create"}` request holding the full conversation, `system` and `tools`.